Trainers at a logistics firm run web sessions from a loud warehouse floor. They ask their developer, Aisha, for a way to cut background noise, change headsets during a call and silence the whole room at once.

Aisha finds all of it among the audio functions of `Stream` in the Zoom Video SDK for Web, the object that `client.getMediaStream()` returns. The Zoom plugin's navigation guide lists them:

- Starting and stopping use `startAudio(options?)` and `stopAudio()`.
- Muting uses `muteAudio(userId?)`, `unmuteAudio(userId?)`, `muteAllAudio()`, `unmuteAllAudio()` and `isAudioMuted(userId?)`.
- Devices are handled by `switchMicrophone(micId)`, `switchSpeaker(speakerId)`, `getMicList()`, `getSpeakerList()`, `getActiveMicrophone()` and `getActiveSpeaker()`.
- Noise is handled by `enableBackgroundNoiseSuppression(enable)`.

```js
const stream = client.getMediaStream();
stream.enableBackgroundNoiseSuppression(enable);
stream.switchMicrophone(micId);
stream.muteAllAudio();
```